"Had concerns about implementation" gives a business owner nothing specific to solve. The customer's own words do, as in "It's not the price, it's that we'd have to shut down the floor for two days". Because paraphrasing strips out the solvable problem, Claude is instructed to record sales call objections word for word. The rule and both examples belong to crm-autopilot, a skill in Anthropic's small-business plugin.